**Onboarding a growing Cloud Accounting Plus team**

Getting new developers set up mattered for Cloud Accounting Plus, among Money Forward's fastest-growing products, as teams in India and Vietnam joined those in Tokyo and Kansai. Before automation, senior engineers were pulled away from their work to help. According to Anthropic's case study, newcomers are now led interactively through frontend, backend and end-to-end repository setup by a system built on Claude Code, started with one simple command:

```
/onboarding
```